An events coordinator at a trade association hosts monthly Zoom webinars. She wants the association's website to list each session once it is set up, reflect edits and removals, display a live banner during the broadcast, and drop the banner afterward.

Five webinar events fit the job. They appear in the webhooks reference of the Zoom plugin, a partner-built Claude plugin in anthropics/knowledge-work-plugins, which catalogs the notifications Zoom sends when actions occur. The webinar names are `webinar.created`, `webinar.updated`, `webinar.deleted`, `webinar.started` and `webinar.ended`.

Her web developer uses `webinar.created` to add a listing, `webinar.updated` to revise it, and `webinar.deleted` to remove it. `webinar.started` turns the banner on, and `webinar.ended` turns it off. Webinars form their own group in the reference, separate from meetings, so the developer matches names with the `webinar.` prefix rather than `meeting.`.